The `google_cloud` extra of the `anthropic` Python package adds Google auth support, which is an optional dependency of the Anthropic Python SDK. That support serves `AnthropicGoogleCloud`, the client for Claude Models on Google Cloud (Anthropic managed), which authenticates with Google Cloud IAM credentials. The extra is named in square brackets in the install command:

```bash
pip install "anthropic[google_cloud]"
```